**Checking what a model supports in the TypeScript Agent SDK**

To learn whether a model accepts a given effort level, read `supportedEffortLevels`, an array drawn from `"low"`, `"medium"`, `"high"`, `"xhigh"` and `"max"`; the boolean `supportsEffort` tells whether effort levels are supported at all. Fast mode and auto mode have their own flags, `supportsFastMode` and `supportsAutoMode`. Adaptive thinking, which leaves the timing and amount of thinking to Claude, is flagged by `supportsAdaptiveThinking`. Any of these can be `undefined`.

```typescript
const acceptsMax = info.supportedEffortLevels?.includes("max");
```

All five fields, and the `info` object here, belong to the TypeScript Agent SDK's `ModelInfo` type.